**Our CTO asked what terms cover signing in with Claude and whether the API is frozen. What do I tell her?**

Tell her it isn't frozen. Signing in with Claude is a Beta Service, which means prerelease software. Anthropic provides it under two things: your agreement with Anthropic (the Commercial Terms of Service are one example of such an agreement) and the Service Specific Terms. While the beta lasts, the endpoints, the parameters and the behavior can all change, so an integration that works today may need updates later. Anthropic also warns that the feature might not be suitable for production use, which your CTO should weigh before the team commits a live product to it.